**What clearing a setting does in the Claude Tag API**

In the Claude Tag API (beta, for Claude Enterprise organizations only), setting a value to `null` makes a Slack channel or workspace inherit it again. The result depends on what was stored and on what is inherited, so the same operation can restrict Claude or release it.

Clearing restricts Claude when an organization limits it to approved channels. After the approved channels are enabled and an organization owner has turned off the default, **Enable Claude Tag in Slack**, some places may still store `enabled` as `true`. An audit of every channel and workspace finds them, and the setting is cleared on each workspace and each unapproved channel. In Python, `null` is `None`:

```python
client = anthropic.Anthropic()

workspace = client.beta.organization.claude_tag.slack_workspaces.update(
    "slws_011CZkZnWa7xPc3uJfZe5LgT",
    settings={"enabled": None},
)
```

From then on, a channel that Claude is invited to inherits the default, and Claude stays off in it.

Clearing can release Claude during a sync from version control, which clears whatever the configuration doesn't declare. Removing a stored `false` can turn Claude on. Removing a guest policy of `restrict` can let Claude answer while a Slack guest is in the channel, which that policy prevents. Any change to a guest policy can also end running sessions. All three cases deserve a check before the sync runs.

Two stored values can't be cleared, and a request that tries returns `400`. One is the reply mode, which sets how Claude takes part in a channel. A sync leaves it out of the request unless the configuration declares a reply mode. The other is an environment that is a restricted runner pool, which only some members may use.